**Q: On Zoom Pro, do Heavy and Resource-Intensive calls come out of the same daily pool?**

Yes. According to the rate-limits reference in the Zoom Plugin, a partner-built Claude plugin in Anthropic's knowledge-work-plugins repository, Heavy and Resource-Intensive requests on a Pro account share one combined daily limit of 30,000 in the main Zoom REST API. Heavy and Resource-Intensive are two of the four categories into which Zoom sorts its endpoints, and each still has its own short-window rate. For Pro accounts the reference lists Light at 30/sec, Medium at 20/sec, Heavy at 10/sec and Resource-Intensive at 10/min. If an integration makes 20,000 Heavy requests in a day, 10,000 remain for Heavy and Resource-Intensive requests together.